**Questions and answers on comparables in the proposal-builder skill**

The proposal-builder skill, in Anthropic's small-business plugin, has Claude price new work from comparables, which are similar jobs in the owner's own history.

**What qualifies a past job as a good comparable?**
It should match the new job on type of work, rough scale and customer type.

**How many are needed?**
The skill's pricing method calls two or three plenty. One is thin, but Claude can use it if it is close.

**What happens when a line has no comparable at all?**
Claude is told not to invent one. The line gets a placeholder and a specific note on what is needed, and the rest of the proposal is built around it. Asking the owner for that number is a five-second request, whereas a made-up figure has to be noticed, distrusted and replaced, and the owner might miss it.

**Which other figures are off limits for guessing?**
The method names six. Labor rates are the owner's core economics, and discounts are always the owner's call. Material costs move constantly and differ by supplier, and a subcontractor's price is not the owner's to give. Lead times are promises to the customer. Quantities read from a photo are barred because estimated square footage is the classic way a job goes underwater.

**Where do future comparables come from?**
Partly from outcome records. Once a proposal is sent, Claude notes whether it was won, lost or got no response, with the final price and, if known, the reason. Wins become tomorrow's comparables, and losses make the next quote sharper. The method remarks that owners almost never track this themselves and that no other part of the plugin captures it.